**Writing a parser. Does the update response for project tags echo only what I sent, or a different shape from a read?**

One parser handles both. In the beta Admin API for Claude Enterprise project tags, setting and reading a claude.ai project's tags return the same object:

```json
{
  "type": "project_tags",
  "claude_project_id": "claude_proj_01KGp4eZNug9ri4kE35RSppq",
  "tags": {
    "cost_code": "CC-4410",
    "team": "research"
  }
}
```

The `tags` field maps each tag key name (the reporting category) to its value. It isn't an echo of your request: after a change it contains every tag the project has, including ones you didn't name. After a removal it contains whichever tags are left, so taking off `team` here would leave just `cost_code`.